**I help run technology for our teachers, and one of them asked me something I couldn't answer. When she saves a lesson from Claude into MagicSchool, where does it end up, and do different rules apply to it?**

It ends up in her MagicSchool Resource Library, and the rules are the usual ones. According to the Claude marketplace listing for the MagicSchool Connector (listed as MagicSchool AI), imported content is stored in the user's Resource Library under MagicSchool's normal retention and privacy policies. The listing describes this as "the same as if you saved the content manually in MagicSchool." A lesson that arrives through the connector therefore falls under the same MagicSchool policies as one she saved by hand.